At a construction firm, project files sit in a folder on an old file server, and nothing stored there can be labeled. The office manager wants the Claude for Office add-in kept off that folder and asks how, given that label-based rules have nothing to match.

For files that can't carry a Microsoft Purview sensitivity label, such as those on a network share, `access_policies` can block the add-in by location. The statement denies `addin.access`, which decides whether the add-in runs on the open document, and its `open_file` resource uses a `file_path` identifier with the `startsWith` operator and a path prefix:

```json
{
  "effect": "deny",
  "action": "addin.access",
  "resource": {
    "type": "open_file",
    "identifiers": [{ "type": "file_path", "startsWith": "//fileserver/restricted/" }],
    "description": "Restricted share"
  }
}
```

If all rules match on paths, the claude-for-msft-365-install plugin's step of collecting label GUIDs can be skipped.